**Two jobs between Zoom's cloud and your bucket**

Getting a recording from the Zoom cloud into S3 or Google Cloud Storage involves two jobs: receiving the recording event and fetching the files. A webhook handler stands between the Zoom cloud recording and your storage in this design. The partner-built Zoom plugin in the GitHub repository anthropics/knowledge-work-plugins assigns the first job to its `webhooks` skill and the second to its `zoom-rest-api` skill, and it documents the whole arrangement as the Recording Download Pipeline.